A new business line or a post-acquisition situation may lack a meaningful budget, and comparing actuals with the prior period then helps, along with tracking trends and sequential performance. Year-over-year growth and seasonality-adjusted views come from setting actuals against the prior year. Shifts in expectations since planning, and problems with planning accuracy, show up when the forecast is set against the budget. These uses of Actual vs Prior Period, Actual vs Prior Year and Forecast vs Budget are laid out by the variance-analysis skill of Anthropic's finance plugin, in the knowledge-work-plugins repository.